# Troubleshooting: the status line stops moving

**Applies to:** agents on the Messages API that show progress updates (beta) from a supported model such as Claude Opus 5.6 or Claude Sonnet 5.6, with `thinking.display` set to `"updates"` and the `thinking-display-updates-2026-08-18` beta. Progress updates are brief notes between tool calls on what Claude found and what it does next.

**Symptom:** Tools keep running, but users see no new status text.

**Check 1: Is it only a short gap?** In a streamed response, several seconds of quiet ahead of a progress update is expected. If the note appears after that wait, nothing is broken.

**Check 2: Does the system prompt ask for updates?** Name the moments when you want them. Before the first tool call and at the end are two typical choices:

```text
Give a progress update before the first tool call and at the end.
```

**Check 3: Did the effort setting go up?** Claude Opus 5.6, Claude Sonnet 5.6 and the other supported models write fewer progress updates at higher effort. A status line that thinned out after such a change matches this pattern.

**Check 4: How long is the chain of calls?** Updates from these models also become less frequent when many tool calls run one after another.

**Fix when the prompt isn't enough:** Track silence in your own loop. Keep a count of tool-calling steps that came back without an update, and when the turn has gone quiet, send a turn-scoped system message (one that applies to the current turn) asking Claude for an update.